An engineer inherits a customer-support bot whose Claude API requests are assembled across a dozen files. One helper shortens old messages, another swaps tools, and nobody has a full list. She has started grepping by hand for anything that alters the conversation before it is resent.

Claude Code has a purpose-built command for this hunt. Under preserved thinking, a `thinking` block (Claude's reasoning from an earlier turn) holds only as long as the `system` prompt, `tools`, and messages that precede it are left alone. The `preserved-thinking-migration` subcommand of the `claude-api` skill finds the code that edits this history and repairs it.

She opens the repository that builds the requests in Claude Code and types:

```text
/claude-api preserved-thinking-migration
```

The skill ships with Claude Code, so nothing needs installing. It states the cost of its test requests and asks for approval before sending them.